**When a Mac has only Apple's git stand-in**

On a Mac without the developer tools that provide git, `/usr/bin/git` is Apple's stand-in rather than an installed git. If something Claude Code is doing requires git and that stand-in is what turns up, Claude Code leaves it unstarted and reports the problem in words. The wording, which can be embedded in a longer message, is `git is not installed on this Mac. To install it, run xcode-select --install, then try again.`